**Q: What actually goes wrong if I let a long tool-calling Claude agent run with no context management?**

Five things go wrong, according to the Claude Cookbook's compaction tutorial of November 24, 2025, which ran a ticket-processing agent on the Anthropic Python SDK tool runner:

1. **Linear token growth:** the full history, tool results included, is resent with each tool use.
2. **Context pollution:** results from earlier tasks stay in context during later ones.
3. **Compounding costs:** every API call carries the data of all finished tasks.
4. **Slower responses:** massive contexts take longer to process.
5. **Hitting the limit:** the conversation eventually reaches the 200k token context window.

Context compaction addresses these problems by summarizing the conversation once it passes a token threshold and resuming from that summary alone.